Claude Platform on AWS authentication is what migrated applications switch to, since first-party API keys don't carry over from an existing Anthropic organization. Workspaces and Claude Console settings don't carry over either, so you create workspaces in the new organization. Requests then authenticate with AWS credentials or with an API key generated in the AWS Console. The Claude Console is not where those keys are generated. Claude Platform on AWS is the Anthropic-run Claude API that you access through an AWS account.